**Self-test: spot the mistake in Claude API C# code**

Each item describes code written with the Anthropic C# SDK. Decide what is wrong before reading the answer.

**1.** A request contains a `BetaClearToolUses20250919Edit` and `Betas = ["compact-2026-01-12"]`.

*Answer:* The flag belongs to `BetaCompact20260112Edit`. Context editing, a beta feature set through `ContextManagement = new BetaContextManagementConfig { Edits = [...] }`, needs `context-management-2025-06-27`.

**2.** The same edit sets `Keep = new BetaToolUsesKeep(3)` but omits `Trigger = new BetaInputTokensTrigger(30000)` and `ClearAtLeast = new BetaInputTokensClearAtLeast(5000)`.

*Answer:* Nothing is wrong. All three settings are optional.

**3.** Tool search is declared as `new ToolUnion(new ToolSearchToolRegex20251119())`.

*Answer:* This non-beta tool requires an explicit `Type`:

```csharp
new ToolUnion(new ToolSearchToolRegex20251119
{
    Type = ToolSearchToolRegex20251119Type.ToolSearchToolRegex20251119
})
```

**4.** A log line reads `response.stop_reason`.

*Answer:* C# properties use the PascalCase form of the API's snake_case field, so it is `response.StopReason`. Likewise `output_tokens` becomes `response.Usage.OutputTokens`.

**5.** A developer calls `client.UserProfiles.Create(...)` and discards what comes back.

*Answer:* The returned id has to be passed as `UserProfileID` on `MessageCreateParams`. User profiles are non-beta, and `.Retrieve(id)` and `.List()` read existing ones.

**6.** Programmatic tool calling and cache diagnostics are moved to `client.Beta.Messages.*` on the belief that they are beta features.

*Answer:* Both are non-beta and use `client.Messages.*`. Programmatic tool calling works with `CodeExecutionTool20260120`, `ToolResultBlockParam` and `ContentBlockParam`. Cache diagnostics are set as `Diagnostics = new() { PreviousMessageID = ... }`, alongside `CacheControlEphemeral` and `ContentBlockParam`.